**Additional credential kinds in the Enterprise Admin Console**

The **Credential kind** field for Claude Desktop 3P, which sets how users authenticate to the inference provider, also offers these choices, depending on the provider:

- **Identity provider sign-in (OIDC)**, for example for Amazon Bedrock behind an authenticating proxy
- **Cloud vendor profile**, an AWS profile or Google Cloud credentials file that you deploy to each device
- **Helper script**, for a credential that comes from a tool on the device

For a helper script, the console stores the path and not the script itself. The script runs under the user's operating-system account.